**Q: I've got Claude Code on my own GPU box. How do I get Binder Gauntlet going?**

Binder Gauntlet is a skill in Anthropic's `anthropics/life-sciences` marketplace for Claude Code, used to design and check de novo miniprotein binders. Running Claude Code on a GPU machine you control is what the Binder Gauntlet guide calls Route A. Its first step, install and select, takes about 5 minutes. In Claude Code on that machine, run:

```
/plugin marketplace add anthropics/life-sciences
/plugin install binder-gauntlet@life-sciences
/status
/model <program model id>
```

The first two commands add the marketplace and install the skill. Use `/status` to confirm that the organisation is correct, then select the program's model with `/model`.